**I'm new to this. I assumed that hooking Claude Code up to an MCP server only lets it read information from my other services. Is it read-only?**

No, it goes further than reading. Anthropic's June 18, 2025 announcement of remote MCP support says Claude Code can access both the tools and the resources that MCP servers expose. That gives it two abilities. It can pull context from third-party services, with dev tools, project management systems and knowledge bases named as examples, and it can take actions within those services. An MCP server is the connection point through which such a service offers its tools and resources to Claude Code.